To cap every session of a Managed Agents deployment at twenty-five dollars, the value to send is "2500", because the beta Claude API counts budget money in cents. Fifty cents is written "50". The value goes in quotes, since a string keeps any float rounding from touching it, and it has to match the pattern `^(0|[1-9]\d*)$`, which excludes "25.00" and "0050". Its length is limited to 19 characters. This value belongs in `amount`, inside `budget.max_list_cost`, in the body of `POST /v1/deployments`.

```json
"max_list_cost": {"amount": "50", "currency": "USD"}
```